A snapshot of a file from a Claude Design project becomes viewable outside that project's sharing settings once the project's content is published as a claude.ai artifact. The Compliance API marks this event in its activity feed, `GET /v1/compliance/activities`, under the type `design_project_artifact_published`. Despite the similar name, `design_project_published` is a different type, used when a template or design system becomes discoverable by everyone in its organization.